**The `nonce` claim and who compares it**

`nonce` is a random value that a Sign in with Claude (beta) back end creates when a sign-in begins, stores with the browser session and sends in the authorization URL. It returns as a claim in the ID token. The two values must be equal, or the app rejects the token. This comparison belongs in the app's own code, not in the JWT library. In this Python sketch, `claims` holds the signature-verified claims and `stored` holds the values saved at the start:

```python
if claims.get("nonce") != stored["nonce"]:
    raise ValueError("nonce does not match")
```